# The Life of a Matter in litigation-legal, Stage by Stage

Anthropic's Litigation Counsel Plugin (`litigation-legal`, in the claude-for-legal repository) follows a matter from opening to archive. One possible sequence runs as follows.

**Opening.** The matter-intake skill asks a uniform set of questions, then writes the matter file and a row in the log. The log is `matters/_log.yaml`, a ledger with one entry per matter. The matter's intake, theory and posture are recorded in `matter.md` inside `matters/[matter-slug]/`.

**Hold.** The legal-hold skill issues a hold, writes the notice as a `.docx` and updates the `legal_hold` fields in the log. The same skill later refreshes the hold, releases it or reports its status. Notices are saved as `legal-hold-v[N].docx`.

**Developments.** Each new event goes in through matter-update, which appends a structured entry and refreshes `last_updated` in the log. The event log, `history.md`, is append-only.

**Timeline building.** On demand, the chronology skill extracts dated events from declared document sources and uploads, removes duplicates and tags significance according to the matter theory. The result is the advocacy-facing `chronology.md`.

**Background monitoring.** While those commands run only when counsel invokes them, the docket-watcher agent is a scheduled agent with a weekly default cadence. It watches court dockets for matters in the active portfolio, pulls new filings, computes candidate deadlines and cross-references each matter's history and deliverables.

**Review.** The matter-briefing skill gives a deep read of one matter from its file and history, and portfolio-status rolls up risk, deadlines and staleness across the whole log.

**Closing.** The matter-close skill archives the matter and captures its outcome. The matter is retained, not deleted.

The house practice profile in `CLAUDE.md` persists across every matter at every stage.